**How do I forbid the skip-all-prompts mode in Claude Code across my organization?**

The mode you mean is `bypassPermissions`, which runs everything without asking apart from a few exceptions and is intended only for isolated containers and VMs. To block it for an organization, set `permissions.disableBypassPermissionsMode` to `"disable"` in managed settings:

```json
{
  "permissions": {
    "disableBypassPermissionsMode": "disable"
  }
}
```

The value is the string `"disable"`. Auto mode, where a classifier model reviews actions, has its own switch. If you want that removed as well, set `permissions.disableAutoMode` to `"disable"` in the same managed settings.